**SSH clients that don't connect from console configuration**

A Windows device running Claude Desktop may be pointed at a non-Microsoft SSH client, or at a program whose `sshClientPath` begins with `%LOCALAPPDATA%\`. Whether such a setting connects depends in part on where it comes from. Neither a third-party client nor a path under `%LOCALAPPDATA%\` makes an SSH connection when the setting is delivered by the Enterprise Admin Console.